**Firewall Change Request: Egress for an MCP Tunnel Test VM**

**Purpose.** One VM with Docker and Docker Compose will run the tunnel stack for MCP tunnels. The feature is in research preview on Claude Platform, and access is requested at https://claude.com/form/mcp-tunnels. The Compose install targets a single host. If availability later calls for more hosts, the same configuration can be copied to them, and each would need these rules.

**Outbound rules requested.**

| Destination | Port | Protocol |
|---|---|---|
| `api.anthropic.com` | 443 | TCP |
| Tunnel edge | 7844 | TCP and UDP |
| MCP servers listed under `routes` in the proxy config | as configured | reachable from the host |

Please open both protocols on 7844, since the requirement covers TCP and UDP.

**Why port 8080 is absent.** The `cloudflared` container, which receives `TUNNEL_TOKEN` as an environment variable, is configured like this:

```yaml
    command: tunnel --no-autoupdate run --url http://localhost:8080
    network_mode: "service:mcp-proxy"
```

That `network_mode` places it in the network namespace of the `mcp-proxy` container, so `localhost:8080` leads straight to the proxy.

**Upstream for this test.** We have no MCP server ready, so we will use the sample Python one, `hello_server.py`. It creates `MCPServer("hello-server")`, exposes a `hello` function through `@mcp.tool()`, and starts with:

```python
mcp.run(transport="streamable-http", host="0.0.0.0", port=9000, stateless_http=True)
```

It runs on the same VM as the Compose service `hello-mcp`, built on `python:3.13-slim` with the mount `./hello_server.py:/app/hello_server.py:ro`. Its command is `pip install --quiet mcp && python hello_server.py`, so reviewers should note that this container installs the `mcp` package as part of its startup. Once real MCP servers replace the sample, the VM must be able to reach them at the addresses set under `routes`.